An escape-room chain has a TypeScript endpoint that answers group booking questions with one block of text. The developer has been collecting Claude's messages into an array just to grab the last entry, and wants something tidier.

The tool runner in Claude's TypeScript SDK (beta) runs the tools Claude calls and feeds back the results. The object that `toolRunner` returns can itself be awaited, and awaiting it produces Claude's final message. Below, `roomScheduleTool` and `groupPriceTool` are the chain's own tools.

```typescript
const client = new Anthropic();
const runner = client.beta.messages.toolRunner({
  model: "claude-opus-5-6",
  max_tokens: 1024,
  tools: [roomScheduleTool, groupPriceTool],
  messages: [{ role: "user", content: "Which room fits eight people on Saturday?" }]
});

const finalMessage = await runner;
for (const block of finalMessage.content) {
  if (block.type === "text") {
    console.log(block.text);
  }
}
```

The `block.type === "text"` test limits the output to text blocks.